Stdout and stderr, a program's standard output and standard error streams, are what an agent reads after it runs a script bundled in an Agent Skill. The agent uses their contents to decide what to do next. For that reason a few design choices make a skill's scripts much easier for agents to use: avoiding interactive prompts, documenting usage with `--help`, writing helpful error messages and producing structured output.